Having linked an AWS account in Anthropic's Verification Portal doesn't let you skip ahead when offering customers zero data retention (ZDR) on Claude through Amazon Bedrock. What shortens the path is AWS having enabled ZDR on the account already. In that case there's no opting in: you determine which customers are eligible, shift everything else to an account without ZDR, and then check the models and set the retention mode. For every other account, linked or not, the first step is **Request access in AWS**.